An analyst at an Enterprise-plan company queries the Claude Code Analytics API with an Admin API key and finds nothing for staff who log in to Claude Code through their subscription. That activity belongs to the claude.ai organization, so the Admin API endpoint never returns it. The programmatic source for it is the Claude Enterprise Analytics API, called with an Analytics API key. Customers on Pro, Max or Team can't take this route, because that API exists for Claude Enterprise alone.